An IT administrator at a manufacturing firm, Adaeze, wants the example Claude Code configuration with the longest list of restrictions, and she needs to know what it leaves out.

That file is `settings-strict.json`, in the `examples/settings` folder of the anthropics/claude-code repository. It has six of the seven restrictions in the folder's comparison table:

- It disables `--dangerously-skip-permissions`.
- It blocks plugin marketplaces.
- It blocks user- and project-defined permission `allow` / `ask` / `deny` rules.
- It blocks user- and project-defined hooks.
- It denies the web fetch and search tools.
- It makes the Bash tool require approval.

The missing item is sandboxing: `settings-strict.json` does not require the Bash tool to run inside a sandbox. The table marks that only for `settings-bash-sandbox.json`. The README describes these examples as community-maintained and possibly unsupported or incorrect, so Adaeze should verify the result herself.